**Q: How does a Claude Code background session pick a carried workflow back up these days? Straight from the handoff file?**

A: It used to, but Claude Code 2.1.300 changed the route. A background session now resumes a carried workflow through the Workflow tool's approval. Previously it ran the workflow from the handoff file. The difference is the approval step: resuming goes by way of the Workflow tool's approval instead of the session running what the handoff file holds. The change applies to background sessions that have a carried workflow to resume.